Stopping criteria for an evaluator-optimizer loop should be set before iteration begins, Anthropic advises in "Common workflow patterns for AI agents—and when to use them" (March 5, 2026). These criteria are maximum iteration counts and specific quality thresholds. In this pattern a generator agent revises content after an evaluator agent's feedback, and without the guardrails the loop can turn expensive: the evaluator keeps finding minor issues and the generator keeps tweaking, while quality plateaus well before the iteration stops.